Visitors at a public aquarium type questions into a kiosk. Some replies from `claude-opus-5-6` are sentences for the screen, and others ask the Go backend for feeding times. The developer needs a dependable way to tell the pieces apart.

Each item of `resp.Content` in the Claude API's Go SDK is a `ContentBlockUnion`, a flattened struct that stands for every kind of content block. Calling `block.AsAny()` yields the concrete variant. Assert it to `anthropic.TextBlock` for reply text, which sits in `.Text`, and use a type-switch case on `anthropic.ToolUseBlock` to find tool calls:

```go
for _, block := range resp.Content {
    if text, ok := block.AsAny().(anthropic.TextBlock); ok {
        fmt.Println(text.Text)
    }
}

// only when resp.StopReason is anthropic.StopReasonToolUse:
for _, block := range resp.Content {
    switch variant := block.AsAny().(type) {
    case anthropic.ToolUseBlock:
        fmt.Println(variant.JSON.Input.Raw())
    }
}
```

Act on tool calls only after a `tool_use` stop, since other stops can cut a call off.